**Q: Two quick ones on the MCP Progressive Disclosure WG: who can widen its remit, and who approves new members?**

Different people handle each. Expanding the scope of the Model Context Protocol (MCP) Progressive Disclosure Working Group requires Core Maintainer approval, so neither the WG Leads nor group consensus can do it alone. That would apply, for example, to taking on organizing primitives by a client's privilege level, which currently lies beyond the group's mandate. Approval of a new WG Member rests with WG Member sponsors. Formal membership is separate from attendance, since the group's meetings are open to anyone.